**Q: Is there any injection risk in `ant` stdin bodies? They're JSON-encoded, so I figured arbitrary text is harmless.**

JSON encoding doesn't cover one case. Anthropic's `ant` CLI treats a string in a stdin body that begins with `@` as a file reference and replaces it with the contents of the local file it names. If someone else controls the text and submits `@./notes.txt`, `ant` sends that file from your machine in the request.

Whenever a body can hold text you don't control, escape a leading `@` in its strings. In JSON the escape is written `\\@`:

```json
{"system": "\\@./notes.txt"}
```

With the escape in place, the leading `@` is taken literally. Without it, the same string is valid JSON and still causes the named file to be sent.